**Documents US Claude customers use to verify a business location**

State of incorporation, business license, or tax ID documentation are the forms of proof that US Claude customers provide when requesting a billing address different from their payment method address. The documentation verifies the customer's primary business location and goes to Anthropic's Support team with the request. Non-US customers provide a VAT registration certificate matching the requested location instead.